Two co-investigators disagree over wording. One has used an international definition of a harmful medical event for years and asks why their starting document quotes the American regulator instead.

Their document is the NIH/FDA protocol template in the clinical-trial-protocol skill of Anthropic's anthropics/healthcare GitHub repository. It uses the FDA definitions of adverse event (AE) and serious adverse event (SAE) because it is meant for phase 2 or 3 Investigational New Drug (IND) and Investigational Device Exemption (IDE) studies. For some studies, it notes, another AE definition may be more appropriate: one from the OHRP Guidance on Reviewing and Reporting Unanticipated Problems Involving Risks to Subjects or Others and Adverse Events, or the ICH GCP (Good Clinical Practice) definition. Whichever they write into Section 8.3.1, a study under an IND must still report according to 21 CFR 312.32(a).